**`Good signature` when verifying a Claude Code manifest**

`Good signature from "Anthropic Claude Code Release Signing <security@anthropic.com>"` is the line `gpg` prints when the cryptographic check of a Claude Code release's `manifest.json` passes. With default settings and a freshly imported key, `gpg` also prints `WARNING: This key is not certified with a trusted signature!`, which is expected. Use the manifest only if the `Primary key fingerprint` line at the end of the output matches Anthropic's published fingerprint, `31DD DE24 DDFA B679 F42D 7BD2 BAA9 29FF 1A7E CACE`, and no `BAD signature` appears.